**What survives when the runner dies midway**

Eval runs can last minutes to hours, so a crash partway through should not throw away the cases already scored. Hill-climbing on a Claude-powered app (`/claude-api hillclimb`, iterating against a fixed eval) handles this by saving each result the moment its case is done. The saved unit is one line per (case, repetition) pair, where `prompt_id` names the case and `rep` numbers the repetition. Those lines accumulate in the variant's `results.jsonl`, for example `baseline/results.jsonl` or `v1/results.jsonl`.